A notification arrives at a wedding-photography platform's backend about the recurring agent job that sorts gallery uploads. The handler currently pages through the job's history and guesses that the newest entry is the one the notification meant.

No guessing is needed in Claude Managed Agents (beta). Each trigger attempt of a scheduled deployment (an agent on a cron schedule) writes a `deployment_run` record with a `drun_` ID, and a `deployment_run.*` webhook event carries that ID as `data.deployment_run_id`. The handler reads the field and passes it to GetDeploymentRun, which retrieves that single run:

```
GET /v1/deployment_runs/{deployment_run_id}
anthropic-beta: managed-agents-2026-04-01
```

The record contains either the created `session_id` or an `error.type`. In the SDKs, the call is `client.beta.deployment_runs.retrieve` for Python and `client.beta.deploymentRuns.retrieve` for TypeScript, both of which add the beta header.